The algorithmic-art skill from Anthropic's anthropics/skills repository specifies the form of the algorithmic philosophy, the aesthetic manifesto that Claude writes before coding a piece. It should run 4-6 paragraphs of poetic computational philosophy, avoid repeating the same points, and be output as a .md file. Two further demands apply. The text should give the next Claude, which interprets it algorithmically, creative room for implementation. It should also stress repeatedly that the final algorithm must feel meticulously crafted by someone at the top of the field of computational aesthetics.